# Briefing: your first review with the commercial-legal plugin

**Scope.** This covers the period just after setup of the commercial-legal (Commercial Counsel) plugin from Anthropic's claude-for-legal repository, when its `cold-start-interview` skill has written your practice profile, the file recording your playbook of contract positions.

**Connect research first.** The skill has Claude ask for a research tool before your first contract review. Citations get verified against a current database when one is connected; otherwise the plugin marks each citation unverified. In Cowork the path is Settings → Connectors. In Claude Code you authorize when a skill prompts you.

**Start with an NDA.** The recommended opening task is to triage an inbound non-disclosure agreement you are sitting on, which the skill describes as a 2-minute feel-out of how the playbook reads. You may instead tell Claude what is on your plate and let it choose.

**The command.**

```
/commercial-legal:review
```

For an NDA it returns a GREEN / YELLOW / RED triage, reserving lawyer time for the agreements that need it. The same command reviews a vendor master services agreement (MSA) against your playbook: it flags deviations, proposes redlines and routes to the right approver.

**What tends to change afterward.** By the skill's account, the parts of the profile adjusted most often after first setup are the escalation thresholds and approval matrix, the positions on limitation of liability, indemnity and DPA (data protection terms), and the "one thing" deal-breaker.

**What watches for drift.** An agent named `playbook-monitor` looks for patterns in your approvals. Five approvals of the same deviation lead it to propose a playbook update reflecting how you actually practice.